Daniel is a blind software developer who works in VS Code with a screen reader. He wants to know whether he can tell what a permission request from Claude Code is asking, or move through his list of sessions, without guessing at unlabelled controls.

Claude Code 2.1.333 improved screen reader support across the VS Code panel. Permission cards, session lists, attachments, plugins, the agent map, dialogs and menus now have names, headings and announcements. For Daniel, that covers the parts he asked about, since permission cards and session lists are both included, along with the menus and dialogs he passes through on the way. He gets these improvements by running version 2.1.333 or later in VS Code.